**Q: Two coworkers at my company are already MCP Members and offered to vouch for me. Will that work for my own Member nomination?**

Not with those two alone, since both come from your company. The Model Context Protocol project accepts two sponsorship routes for a Member candidate. The first is two sponsors who are Members or Maintainers, and they must belong to different organizations. The second is a single sponsor who is a Core Maintainer or a Lead Maintainer. You could therefore pair one coworker with a Member or Maintainer from a different organization, or find one Core or Lead Maintainer. Approval then works by no-objection: existing Members must raise no objection within 7 days of the nomination.